# Who retries? Live and batched JSON output requests compared

With JSON outputs, part of Claude's structured outputs feature, the API compiles your JSON Schema before Claude runs. Two errors can interrupt that step: a 429 `rate_limit_error` carrying the code `schema_compilation_rate_limit_exceeded`, and a 529 `overloaded_error`. Some rules and limits differ on Claude 5.5 and earlier models.

| Situation | Live request | Request in a batch |
|---|---|---|
| Organization's compile-time share is used up (429) | Retry later, or send fewer different schemas | The API retries until the batch expires |
| API is busy compiling schemas (529) | Retry later | The API retries until the batch expires |

On Amazon Bedrock and Claude Models on Google Cloud (Google managed), the first row arrives as a 529 error instead.

**Batch retries have an end.** They stop when the batch expires.

**Check how many schemas you send.** Suppose a survey tool builds a separate schema for each questionnaire. Sending many different schemas is one way to exhaust the organization's share. From then on, a familiar schema that compiled earlier can fail with `schema_compilation_rate_limit_exceeded` as well, so consolidating questionnaires into a few shared schemas is worth considering.

**Check where the request comes from.** Using only one schema is no guarantee against these errors. Lower your sending rate when any of the following holds, because such requests get the errors more readily:

- The workspace has a customer-managed encryption key.
- The organization has HIPAA readiness enabled.
- The request goes through Claude Models on Google Cloud (Google managed) or Amazon Bedrock.